Live sessions survive a bad poll response on Claude Code self-hosted runners from v2.1.246 onward. Earlier runners mistook a response that wasn't the queue's expected JSON for an empty work queue, and that could end running sessions or cause the runner to exit. A current runner, the process executing cloud sessions in a self-hosted environment (public beta, Team and Enterprise plans), rejects the response, tries again on the failed-poll schedule, and continues serving its sessions. Each rejection is recorded under the `transport` kind of `claude_code_self_hosted_runner_poll_errors_total`.